**I forgot to tag Claude in my Slack message, so I edited it and added @Claude. I assumed it would notice the edit, but ten minutes later there's still nothing. Is it broken?**

It's working as designed. Claude Tag, the Claude app you mention in Slack, picks up mentions only from new messages. Going back to a message you already sent and editing it to include `@Claude` doesn't trigger a response, so waiting longer won't help.

Post a new message that has the `@Claude` mention in it when you send it.